Picture a coding agent in Claude Managed Agents (beta) that has tried two fixes for a failing build, seen both fail, and wants direction before a third attempt. It could equally want a plan checked at the outset or its changes looked over at the end. Each case calls for strategic input from another model in the middle of a turn, requested by the session's primary thread. The feature built for this is the advisor, and a developer provides one by filling in the `advisor` member of the agent's `multiagent` configuration with an advisor model ID.